**How the actor appears on a memory version**

A session can be named as the actor on a memory version, which is one history entry in a Claude API memory store (beta). The example response for retrieving a version expresses this with a small nested object of two keys:

```json
{"session_id": "x", "type": "session_actor"}
```

Here `"x"` is a placeholder for the session's ID. That example uses this same shape in two places, under `created_by` and under `redacted_by`.